To keep configuration short, a solo developer of a beekeeping journal app leaves the choice of backup model to the Claude API. Most declined requests are handled, but an occasional one still reaches the user as a refusal.

The app has server-side fallback set to `"default"`. Fallback means retrying a refused request on another model, and with this value default routing supplies the recommended model. Some refusal categories have no recommended model, so a refusal in one of them can be returned as it is.

The developer should keep checking `stop_reason` for `refusal` even with `"default"` in place, and look in the response for the cause. If the category allows it, the app can retry on another model in its own code. The troubleshooting guidance for server-side fallback has the next step for this case.